**Replay or retry after a user profile ID mismatch?**

*A bug swapped the `passthrough` user profile ID on one continue request and we got `thread_not_found`. My instinct is to run our usual full replay.*

Hold off on the replay. For Claude API message threads (beta, `message-threads-2026-08-12`), the `passthrough` user profile ID on a continue request is compared with the create request's. Adding one, changing it or leaving it out produces that 404.

Since your mismatch was accidental, put the original ID back and retry the continue request. A replay, meaning the whole conversation resent in a new create request, can lose earlier thinking blocks. To prevent a repeat, send the same ID on every request of the thread, or send none on any of them.